**Background job process forks mid-request: is my Claude client still OK?**

*Our Ruby job runner sometimes forks while other work is running. I read that the Anthropic SDK client is threadsafe, so forking must be fine too, right?*

Thread safety and fork safety are separate guarantees in the Anthropic Ruby SDK. An `Anthropic::Client` instance is threadsafe, so several threads can use it at once. It is fork-safe only when it has no HTTP requests in flight, which means a fork that happens while a Claude API call is still running falls outside the guarantee. Fork at a moment when the client is idle.

The thread safety also doesn't extend to the rest of the library. Unless otherwise specified, the SDK's other classes have no locks protecting their underlying data structures, so don't assume they can be modified from several threads at once.